Preventing all writes to agents on Claude Platform on AWS takes an IAM deny on three actions, and none of them begins with `Delete`. Hard delete is not supported for agents, and archiving is the only option offered in its place, so denying `aws-external-anthropic:Delete*` does not stop an agent from being archived. The set to deny for the write routes under `/v1/agents` is `CreateAgent`, `UpdateAgent` and `ArchiveAgent`.